**What does "not available for HIPAA-configured organizations" mean? I assumed async tools worked for any organization on the Claude API.**

They don't. An organization that has HIPAA readiness enabled can't use async tools, and the Messages API rejects such a request with this 400 error before it calls Claude. A request counts as using async tools if it has the wait tool, a result with `status: "running"`, or a late result that follows an earlier result of the same call.

Convert the async calls into ordinary calls, each with a single final result: end any running call, put the output Claude should keep in place of the first result, and remove the late results from `messages`. Take the wait tool out of `tools` as well.